# Pull request comments: an offboarding script for Claude Platform OAuth

The script below runs when a customer closes their account. It calls the revocation endpoint of Claude Platform OAuth, a Beta Service that might not be suitable for production use.

```bash
status=$(curl -s -o out.json -w "%{http_code}" \
  https://auth.claude.com/v1/oauth/revoke \
  -d client_id="$CLIENT_ID" \
  -d client_assertion_type="urn:ietf:params:oauth:client-assertion-type:jwt-bearer" \
  -d client_assertion="$ASSERTION" \
  -d token="$ACCESS_TOKEN" \
  -d token_type_hint="access_token" \
  -d user_profile_id="$PROFILE_ID")
[ "$status" = "200" ] && echo "connection ended"
```

**1. Two targets.** Besides client authentication, the endpoint takes exactly one of `connection_id`, `user_profile_id`, or `token`. This call sends two. Keep `user_profile_id`: a `uprof_` ID ends all of our connections on that profile, which is what account closure needs. `connection_id` would end just one `ocon_` connection.

**2. Drop `token`.** It normally ends the token's connection and all its tokens. For a customer who approved the deprecated `org:billing_attribution` scope, though, an access token ends only itself and the connection survives.

**3. Remove `token_type_hint`.** `auth.claude.com` accepts the parameter and does nothing with it.

**4. HTTP 200 does not prove a connection ended.** Read the body:

```json
{
  "revoked_connection_ids": ["ocon_01HV9Z"]
}
```

An empty list also comes with 200. It can mean the ID or token is unknown or belongs to another app, the connection had already ended, or a token ended without a connection ending. The response gives no indication of which, so the log should say only that no connection IDs were returned.

**5. Stop queued jobs.** After the connection ends, its tokens stop working, and Claude API requests that bill this customer fail with `user_profile_billing_not_authorized`. A deprecated-scope access token is the exception and might work until expiry.